**Supervision routing in the legal-clinic `status` skill**

Anthropic's claude-for-legal GitHub repository includes a legal-clinic plugin for law school clinics, where students supervised by clinical professors provide free legal services. Its `status` skill turns case notes into a summary for one of three readers:

```
/legal-clinic:status client
/legal-clinic:status internal
/legal-clinic:status court
```

The audience determines more than tone. It also determines how the draft is routed for supervision, and the skill takes that routing from the clinic's config file at `~/.claude/plugins/config/claude-for-legal/legal-clinic/CLAUDE.md`. To flag a draft is to mark it for the supervisor's review.

Each audience has its own rule and its own reason. A client-facing update is usually a flag trigger, since it is client communication. An internal status receives no flag, because its reader is the supervising professor and it is going to that person anyway. A court-ready status report is always flagged if the clinic has enabled its formal review queue, on the ground that it is a court filing.

The strength of the wording differs across the three rules. "Usually" leaves room for the client case to vary. "Always" in the court case comes with a condition, namely that the formal queue is turned on.

Routing a court report for review does not send it to the court. The skill states that it files nothing. Its part is to draft the document. The professor then reviews the draft, and the filing itself happens according to the clinic's own procedure.